Writing your own summarization prompt discards some protective wording that you then need to restate. On Claude Opus 5.6 and Claude Sonnet 5.6, the built-in prompt asks Claude to omit anything that a system prompt or system message marks as not to be revealed, to preserve the rule guarding it, and it permits what the user shared. Even with these directions a protected value may slip through, so keep the summary text out of anything end users see. The custom prompt is the `instructions` field of `compaction` in on-demand compaction, a Claude API beta enabled by `compact-2026-09-04`.